# How to scroll Claude Code's fullscreen rendering on a MacBook keyboard

In fullscreen rendering (a research preview of the Claude Code CLI, enabled with `/tui fullscreen`), scrolling shortcuts rely on `PgUp`, `PgDn`, `Home`, and `End`. A MacBook keyboard has none of these keys, so follow these steps.

**1. Use `Fn` with the arrow keys.** Each combination sends one of the missing keys:

| Press | Sends |
| :- | :- |
| `Fn+↑` | `PgUp` |
| `Fn+↓` | `PgDn` |
| `Fn+←` | `Home` |
| `Fn+→` | `End` |

**2. Don't count on `Ctrl+Fn+→`.** The default shortcut for jumping to the latest message is `Ctrl+End`, but macOS doesn't deliver `Ctrl+Fn+→` to Claude Code. Out of the box, a MacBook has no chord that jumps to the bottom.

**3. Choose a replacement.** You can click the `Jump to bottom` button that floats over the transcript while you are scrolled up. You can turn the mouse wheel until you reach the bottom, which resumes following new output. Or you can bind the `scroll:bottom` action to a chord that your keyboard is able to send.

**4. Check the button's hint.** The hint on `Jump to bottom` matches the keyboard in use. On macOS it suggests a click, or `Fn+↓` to scroll, since `Ctrl+End` never arrives from a Mac keyboard. After you rebind `scroll:bottom`, the button displays your own chord, on every platform.

**5. Bind more actions if you want them.** The other scroll actions are rebindable too. Among them are half-page and full-page variants that ship without a default binding.